**Q: Way to opt out of interleaved thinking in Claude Code? Since which version?**

Yes, since version 1.0.1. That release added `DISABLE_INTERLEAVED_THINKING`, which gives Claude Code users the option to opt out of interleaved thinking.

Version 1.0.1 is the changelog entry that follows 1.0.0, the general availability release, and it carried two other changes. Model references were improved to show names specific to the provider, which at that release meant Sonnet 3.7 for Bedrock and Sonnet 4 for Console. Documentation links and the OAuth process descriptions were also updated.